# Help desk Q&A: which fixes are safe for Claude for M365 data?

**Where exactly does the add-in save things?**
Claude for M365 writes to IndexedDB databases and to local storage, two kinds of browser storage. All of it sits inside the operating system profile of the user who is signed in to the device.

**A user's add-in is misbehaving. Can we uninstall and reinstall it?**
Yes. Removing the add-in and installing the same one again leaves stored data, including chat history, in place. The storage belongs to the address that the add-in is served from, `https://pivot.claude.ai`, and the reinstalled add-in opens that address again.

**We want to bump the manifest version. Will users lose conversations?**
No. A version bump keeps the stored data intact.

**We need to issue a new add-in ID to clear an Admin Center cache. Is that riskier?**
It has the same outcome as a version bump: the data stays. Storage is not looked up by add-in ID.

**Can we wipe the user's profile as a repair step?**
Export first. The databases and local storage are inside that profile, so wiping it destroys chat history, uploaded skills, connector registrations, and credentials.

**Which other device operations need an export?**
Rebuilding or reimaging the device destroys the data in the same way, and handing the device to another person also loses it. Schedule the export before the work starts.